At a veterinary clinic chain, the front-desk agent passes refill questions and appointment booking to two helper agents. The team wants to add a third helper for vaccination reminders, and a developer wonders whether every delegation setting has to be resent.

Most of them don't. In Claude Managed Agents (beta), those settings live in the agent's `multiagent` block. When the stored block and the update both have the `multiagent_20261001` type, the API merges the update into the stored block. Any setting left out keeps its stored value, at the top level of the block and inside `subagents` or `workflows`.

The helper list is the exception. A `predefined_agents` list that the update contains overwrites the stored list. The clinic therefore sends all three helpers, because a list holding only the reminder agent would drop refills and booking.